Keeping Anthropic out of contact with protected health information (PHI) that users upload depends on where inference runs. Anthropic receives no user data, prompts, or completions when the provider is Amazon Bedrock or Google Cloud's Agent Platform. On the Google platform, this stops holding for a Claude model once the organization enables data sharing for it, because Anthropic can then access the prompts to that model and its responses. The product that behaves this way is Claude Desktop on third-party (3P), the mode in which Claude Desktop uses an inference provider chosen by the organization.